Priyanka runs operations for a small online shop. A scheduled agent job that compiles daily orders already exists in her Anthropic organization, and she wants Terraform to manage that job without creating a second copy.

The Anthropic Terraform provider, which is in public beta, calls such a job a deployment: a configured instance of an agent, bound to an environment, credentials, initial events and an optional schedule. Its `anthropic_beta_deployment` resource supports import, so Priyanka can bring in the existing deployment with the `terraform import` command and the deployment's ID:

```shell
terraform import anthropic_beta_deployment.example_beta_deployment '<deployment_id>'
```

Here `example_beta_deployment` is the sample resource name from the provider's documentation. Priyanka replaces it with the name of her own resource block and puts her deployment's ID in place of `<deployment_id>`.